**What's the default outcome in Claude Tag for a request that no entry and no credential matches: allow or deny?**

That depends on the host. In an Anthropic-hosted environment, when Agent Proxy finds no matching domain entry or Bundle credential, it distinguishes two cases. If some allow entry limits that host to certain methods or paths, the request is refused, and that entry can sit at any precedence level, from the channel out to the organization. An entry for `*` doesn't count, and neither does one limited only by port. For every other host, the request goes through only if the environment's network access setting allows it. So an allow entry for `example.com` restricted to `^/docs/` causes an unmatched request for `/blog/` to be refused. The Claude Tag API is a beta for Claude Enterprise organizations only.